**Q: I've written plenty of REST clients and expected PUT or PATCH for editing an agent. The Claude API beta seems to use POST for updates. Am I reading that right?**

You are. In the Claude API beta, Update Agent is a POST to the agent's own path, the same path that Get Agent reads with GET. The six agent endpoints are:

```
POST /v1/agents                      (Create Agent)
GET  /v1/agents                      (List Agents)
GET  /v1/agents/{agent_id}           (Get Agent)
POST /v1/agents/{agent_id}           (Update Agent)
POST /v1/agents/{agent_id}/archive   (Archive Agent)
GET  /v1/agents/{agent_id}/versions  (List Agent Versions)
```

Creating, updating and archiving all use POST, and the path tells them apart. Listing agents, getting one agent and listing an agent's versions all use GET.